**Q: Am I right that I have to look up scopes for each Zoom Rooms call separately?**

Yes. The Rooms API reference in the partner-built Zoom plugin for Claude (`rooms.md` in the `rest-api` skill, repository anthropics/knowledge-work-plugins) states that Zoom defines scope names per operation and that the names are frequently granular. It advises checking the Zoom API Hub page for the operation to get the exact scopes before implementation. The endpoint tables in `rooms.md` give a method, endpoint, summary and operation ID, with no scope column. If you plan to call both `listWorkspaces` and `createWorkspace`, for instance, check each operation's page.